**Reading the event stream of a `write_file` call in the Claude API**

Consider a streamed request in which Claude saves a long document through this user-defined tool:

```json
{
  "name": "write_file",
  "description": "Write text to a file",
  "eager_input_streaming": true,
  "input_schema": {
    "type": "object",
    "properties": {
      "path": {"type": "string"},
      "contents": {"type": "string", "description": "Full file contents"}
    },
    "required": ["path", "contents"]
  }
}
```

The line `"eager_input_streaming": true` is a sibling of `input_schema`, not a member of it. It belongs to this one tool, and other tools in the request need their own setting.

An event log for the call shows three stages:

1. `content_block_start` opens the tool call.
2. `input_json_delta` repeats, each event carrying a fragment of the JSON input.
3. `content_block_stop` closes it.

Delete the flag and the log lists those same event types in that same order, so a handler that dispatches on event type keeps working either way. The timestamps tell a different story. Without the flag, the Claude API buffers and validates `contents` before releasing it, which produces a long silent pause while Claude generates the file. With the flag, the first fragment arrives immediately, later ones follow as they are generated, and the fragments are longer.

The log cannot show what was given up. Eager input streaming trades away the API's validation guarantee for this tool's input, so the accumulated fragments may be invalid JSON or may be cut off at `max_tokens`. The client should validate the parsed input against the schema before it writes any file.